The **Egress** list in Claude Desktop on third-party (3P) is the allowlist that the in-app configuration window computes from the current settings and can export as a text file for a firewall team. It can omit the hosts for four features: the local Microsoft 365 connector, automatic plugin updates in local Code sessions, **Sign in with Claude Console**, and Import from claude.ai. An administrator who uses any of these features must allow its hosts on the perimeter firewall, even when the list doesn't show them.